A developer on a code review product has hand-written plumbing for the agent's `run_tests` custom tool: spot the request, call the function, post the result, recover when the connection drops. Each new tool adds more of it.

The TypeScript SDK for Claude Managed Agents offers the session tool runner for this work. It runs allowed custom tool calls, sends their results to the session and reconnects on its own. It is created from the session ID and a list of tools:

```typescript
const runner = client.beta.sessions.events.toolRunner(session.id, { tools: [runTests], maxIdleMs: 0 });
```

Here `runTests` is a tool defined with the SDK's `betaZodTool` helper and named as on the agent. Setting `maxIdleMs: 0` means no idle timeout. The runner neither sends confirmations nor shows the agent's messages, so it runs beside the developer's own event loop. Use the latest SDK version with it.